The founder of a two-person bookkeeping startup knows exactly what his agent should do and what it must never touch. He has no wish to run servers for it or write code for when a step fails.

Claude Managed Agents divides the work along that line. Users define the task, the tools and the guardrails. Anthropic runs the agent on its infrastructure and handles the agentic loop underneath, the repeated cycle of asking the model what to do, running a tool and feeding the result back. What Anthropic handles includes giving the agent an execution environment to call tools, recovering when something fails, and multi-agent orchestration. The founder's part is to specify the bookkeeping task, choose the tools the agent may use, and set its guardrails.